Agent Proxy is the component that links Claude's requests to federated connections in Claude Tag's Federated agent access. When a request from Claude's sandbox needs one of your systems, Agent Proxy matches it by destination to a connection that applies to the Slack channel. Nothing matches, and no identity token is issued, until an admin has both connected a system and applied the connection to that channel. One exception matters: if an allowed domain covers the same host, the request can go out with no token.